**Comparison: `metadata.user_id` versus a user profile in the Claude API**

Two mechanisms can distinguish the end customers behind your Claude API traffic, and they differ in what happens when one customer misbehaves. An end customer is a person or a company that uses Claude through your product or platform. Every request such a customer causes arrives at Anthropic under your organization.

| | No user profiles | One user profile per end customer |
| --- | --- | --- |
| What separates customers | At most a free-text `metadata.user_id` | An opaque `uprof_` ID that Anthropic issues |
| Setup | No profile to create | One `POST /v1/user_profiles` call for each end customer |
| Reach of a safety enforcement action | One customer can trigger an action on your whole organization | The action can apply to that customer's profile |

The last row matters because Anthropic runs automated safety classifiers over API traffic. When profiles are absent, a single end customer's requests can lead to an enforcement action that covers the organization, and with it everyone you serve.

A user profile changes this by letting Anthropic tell one customer's requests apart from your own requests and from those of other customers. A restriction or ban can then apply to the one profile. When it does, requests from your other end customers are unaffected.

To use profiles, create each one once. The response to `POST /v1/user_profiles` returns the profile along with its `uprof_` ID, which holds none of the details you supplied. From then on, send that ID on every request you make for that end customer.